The `cobrowse_session_completed` event carries per-session metrics in the analytics example of the partner-built Zoom plugin's co-browsing guide (anthropics/knowledge-work-plugins). The guide names five key metrics for Zoom Cobrowse effectiveness: average session duration, issue resolution rate, customer satisfaction (CSAT), time saved versus phone support, and conversion rate (form completion).

```javascript
const metrics = {
  sessionDuration: calculateDuration(startTime, endTime),
  issueResolved: true,
  customerSatisfaction: 5,
  formFieldsCompleted: 12,
  annotationsUsed: 8
};

analytics.track('cobrowse_session_completed', metrics);
```